Marek inherits a Claude Code plugin from a colleague who changed teams. Opening one command file, he can't tell which outside actions it takes or whether he has to log in to anything first.

A short piece of documentation inside the command would have told him. The tool-usage guide of the mcp-integration skill in Anthropic's plugin-dev toolkit recommends an "MCP Tools Used" section, where MCP stands for Model Context Protocol. It lists each tool with its purpose and notes prerequisites, such as being authenticated to the service before running the command. The guide's Asana example is one Marek can adapt:

```markdown
## MCP Tools Used

This command uses the following Asana MCP tools:
- **asana_search_tasks**: Search for tasks matching criteria
- **asana_create_task**: Create new task with details
- **asana_update_task**: Update existing task properties

Ensure you're authenticated to Asana before running this command.
```